Weekly match recaps for a fantasy-football site come from Claude. During the regular season the writer-bot should pick up each prompt improvement right away, but for the playoffs the editors want exactly the setup they approved.

Claude Managed Agents (beta) handles both through the `agent` field of `POST /v1/sessions` (`sessions.create()`), the call made on every run to start a session from a saved, versioned agent configuration. The field takes two forms:

```
agent: "agent_abc123"
agent: {type: "agent", id, version}
```

The first, a plain string, is shorthand that uses the agent's latest version, which suits the regular season. The second, an object, pins the explicit version given, so playoff recaps pass the agent's ID with the approved version. Either form needs an agent that was already created through `POST /v1/agents`.